An HTTP failure from a Model Context Protocol (MCP) server that has nothing to do with authentication is classed by Claude Managed Agents (beta) as a connection problem, together with timeouts and network errors. The same classification is used if an organization admin has turned off the MCP connector, so the server is not always at fault. Rejected or missing credentials fall under a separate type, `mcp_authentication_failed_error`. For the reachability cases and the disabled connector, the `session.error` event carries `mcp_connection_failed_error`.